**Tying every inference request in a Claude API Workspace to one user profile**

A Workspace can be bound to a single user profile so that inference requests naming another profile, or no profile at all, are rejected by the API. The binding is permanent, with no later removal or replacement. Deleting the profile becomes possible only after all Workspaces that have it are archived. The binding is made by passing the profile's ID as `user_profile_id` in the beta Create Workspace request, `POST /v1/organizations/workspaces`.

```json
{
  "user_profile_id": "<ID of the profile>",
  "name": "Single-profile workspace"
}
```